`/invite @Claude` is the Slack command that brings Claude Tag into a channel. Once the app is installed in the workspace, a team member without admin rights can run it in the on-call channel and in each alert channel to be watched, according to the On-Call Kit's TAG-SETUP.md. The same person can also create, list, edit and disable routines in the channel. Asking "what routines are set up here?" is the example given.